# Reading batch status and request results as two separate layers

A Message Batch in the Message Batches API reports progress at two levels. The batch has one `processing_status`, and each request has its own result. Correct handling reads both.

## The batch level

Consider these fields from Anthropic's example response to a cancel call:

```json
{
  "processing_status": "canceling",
  "request_counts": {
    "processing": 2,
    "succeeded": 0,
    "errored": 0,
    "canceled": 0,
    "expired": 0
  },
  "ended_at": null,
  "cancel_initiated_at": "2024-09-24T18:39:03.114875Z",
  "results_url": null
}
```

The cancellation has a start time, yet the `canceled` count is zero, both requests are counted as `processing`, and there is no end time or results URL. Later, the batch settles at `ended`. That status alone doesn't say how much work was done: a canceled batch might hold partial results from requests processed before the cancellation.

## The request level

A result can contain a message while the turn itself is incomplete. When a request uses server tools, the server-side agentic loop may stop with `stop_reason: "pause_turn"`. This Python SDK loop separates those results:

```python
import anthropic

client = anthropic.Anthropic()

for result in client.messages.batches.results("msgbatch_01HkcTjaV5uDC8jWR4ZsDV8d"):
    outcome = result.result
    if outcome.type == "succeeded" and outcome.message.stop_reason == "pause_turn":
        print(f"Needs continuation: {result.custom_id}")
```

How to continue depends on the original request:

- **Without Resumable Messages:** put the paused assistant content into a follow-up request, using the `pause_turn` continuation pattern. Either a batch request or a synchronous Messages API request works.
- **With Resumable Messages (beta) enabled:** resume in a later batch, supplying the resumption token as well as the paused content. Do so promptly, because the token can expire soon after the batch ends.